**Can I see the code Claude ran and what it produced?**

*Hi all, I'm looking at a Compliance API transcript of a local session where Claude used the code execution tool. The result just says some non-text items aren't shown. Did the capture break?*

Nothing broke. In transcripts of local sessions (sessions on users' machines, Claude Enterprise only), non-text items inside a tool result are replaced by a single `[N non-text item(s) not shown]` entry, and the `tool_result` block's `truncated` field is `true`. Output from the code execution tool is treated this way, and so are web search results.

The request side survives. The matching tool call is still returned, with the code or the search query in its `input`, which is a JSON-encoded string.